When no one in a Claude Enterprise organization can see a particular connector, whatever role they hold, the connector may not have been made available to the organization in the first place. That availability decision belongs to an Owner or Primary Owner. The control is called the organization gate, and it has to be open, together with the role gate and the member gate, before Claude can reach data in the connected application.